Claude Design accepts reference material at any point in a project, and more context gives better output. Screenshots of existing designs, competitor products, wireframes, images, or an existing slide deck or document with a style worth replicating all suit "make it look like this" requests. Linking a code repository serves a different purpose: Claude learns the existing components, architecture and styling patterns, which makes prototypes more production-ready from the start.